A `default` profile being tried ahead of Workload Identity Federation points to one Anthropic SDK in particular: TypeScript before 1.0. Trying the active profile ahead of federation is a wider trait, shared by that TypeScript range, PHP before 1.0 and Python before 2.0. Current Anthropic SDKs put federation before the active or default profile, because they use the credential order of the `ant` CLI with its platform steps removed.